Marcus, a freelance grant writer, already uses the Claude app most days. When he saw that Anthropic had another app with Claude in it, he wondered whether it overlapped with what he had or would sit next to it.

Anthropic's webinar "Meet Claude Duet: Your Proactive Agent for Work," scheduled for Dec 17, 2026, had his questions on its agenda. One item was what a proactive agent is, the role Claude plays in Claude Duet, where it comes to the user first. A second was how Claude Duet differs from the Claude app. The presenters also planned to walk through how to use Claude Duet alongside other Claude products. For an existing Claude app user like Marcus, the comparison and the walkthrough were the parts that addressed his situation directly.